A member of an organization that was paused for unusual activity may want Anthropic to look at the hold again. When that member's own Claude account is in good standing, they log in and find every on-hold organization listed on the restricted account screen. To have the Safeguards team take a second look at one of them, the member clicks "Request a review" on that organization.